So that a reader "isn't kept in suspense", proofs written up by Anthropic's math-olympiad skill state the whole result in a theorem at the top of the Solution, whether the answer is yes, no or a specific value. An exact, unparaphrased restatement of the problem precedes it. Lemmas that are reused or structurally load-bearing go before the main proof, which advances through bold named steps to this final one:

```latex
\textbf{Step $n$: Conclusion.}
% One or two sentences. Make the contradiction / induction close / final
% computation land visibly.
\end{proof}
```

This layout is fixed by the skill's LaTeX output template.